# Retrieving a plugin marketplace with the Plugins API

The Plugins API of the Claude API includes an endpoint for looking up one plugin marketplace when its ID is already known. It is called Get Plugin Marketplace:

**GET** `/v1/organizations/plugin_marketplaces/{marketplace_id}`

A successful call returns a `PluginMarketplace` object describing that single marketplace.

## Who can use it

Only Claude Enterprise organizations have access to the Plugins API, and the restriction applies to this endpoint. Two groups are excluded: Claude Platform (Claude Console) organizations, and organizations that have HIPAA readiness enabled.

## Identifying the marketplace

The endpoint has one path parameter, `marketplace_id`. It is a string holding the ID of the plugin marketplace, and such IDs carry the prefix `marketplace_`. An example is `marketplace_01HxQ3v9KpZ2mTn8RwLc4Ys7`.

## What comes back

A sample 200 response for a marketplace named `engineering-tools` has ten top-level fields: `id`, `created_at`, `default_installation_preference`, `last_sync_ended_at`, `last_sync_read_sha`, `name`, `owner`, `source`, `sync_status` and `type`. Of these, `owner` is a nested object with its own `type` field.

Several fields in that sample hold short string values:

| Field | Sample value |
|---|---|
| `type` | `"plugin_marketplace"` |
| `default_installation_preference` | `"auto_install"` |
| `owner.type` | `"organization"` |
| `source` | `"directory"` |
| `sync_status` | `"success"` |

The top-level `type` and the nested `owner.type` are separate fields, so code that reads the response should refer to each by its full path.